The pptx skill in anthropics/skills, Anthropic's PowerPoint instructions for Claude, warns about a gap between previewing a deck and opening it. Font names written into a .pptx file are rendered by the user's PowerPoint, but the skill's visual QA, its check of rendered slides, runs through LibreOffice. LibreOffice substitutes fonts it does not have, and for some fonts the substitute has different widths. The QA preview can therefore show text overflow, or text that fits, where the real deck will not.